`Ctrl+B` in Claude Code backgrounds running tasks, meaning Bash commands and agents. Anyone working inside tmux presses it twice. `Ctrl+T` serves a separate purpose: it shows or hides Claude's to-do checklist in the status area. That checklist is not the background-task view, so it is the wrong place to look for work you have backgrounded. The `/tasks` command is what displays running shells and subagents.